The setup wiki for a dental-scheduling software group has a single line under "pull Claude activity into our dashboard": generate a credential. That line is wrong for some of the group's teams, because Compliance API setup begins with enabling the API, and the step after it depends on the organization type.

- **Claude Enterprise:** enable the API, then create a Compliance Access Key in claude.ai.
- **Standalone Claude Console organization on the Claude API:** enable it, then create a new Admin API key, which reaches the Activity Feed, the stream of organization events.
- **Claude Platform on AWS, or Claude Models on Google Cloud (Anthropic managed):** enable it and stop. These organizations create neither key and read the Activity Feed with their cloud credentials.

Linked Claude Console organizations that have accepted the Enterprise Frontier Safeguards and Enterprise Data Controls terms skip these steps.